Signing in to a single StoreConnect store, and getting confirmation of which store, which environment and which identity the session is using, takes one command in the StoreConnect Agent Skills plugin from the Claude marketplace. Rules about the platform and about tool selection come from loading the `storeconnect-platform` skill. The sign-in command itself is `/sc-auth`.